AWS GovCloud does not have Resumable Messages, the beta feature that lets one Claude assistant turn span several Messages API requests with a resumption token. The exclusion covers both Bedrock offerings: Amazon Bedrock and Amazon Bedrock (bedrock-runtime). A model such as Claude Opus 5.5 appears on the Resumable Messages list of each offering, but that listing does not extend to AWS GovCloud.